**Q: First thing payroll-prep checks, and why?**

Step 1 of the payroll-prep skill, from Anthropic's small-business plugin, fixes the pay period before anything else happens. It confirms the period's start and end dates, the pay date, and who is in the run. The roster check covers new hires who started mid-period, anyone terminated and anyone on leave. The period comes first because getting it wrong duplicates or skips a week of someone's pay. The skill notes that this mistake is surprisingly easy to make when a pay period straddles a month end.